**Worked Example: A Hiring Run with an HTML Preference**

Suppose an owner using Anthropic's Small Business plugin has chosen the styled page, an HTML artifact, as the document format, and then runs the `job-post-builder` skill. The rules in `small-business/shared/document-format.md` settle the format of each piece.

*The job post and interview guide.* Both follow the owner's preference, because they are typically pasted or read rather than filed. This owner receives them as HTML artifacts, the format the file calls the default on the grounds that it is easy to view, easy to share by link and needs no download. Had the owner planned to paste the text into a job board or an ATS (applicant tracking system), plain markdown or text is the option described for that use. Word is described as the fit for owners who print, attach files to email or hand-edit before sending.

*The offer letter.* It stays a real file by default, since Phase 6 of `job-post-builder` routes it to DocuSign for e-signature and DocuSign needs an actual document to attach. The one-line explanation given for Claude to use is: "This one still needs a real file for DocuSign — making the .docx for that, the page is still there to review first."

*An upload-only job board.* If the destination accepts nothing but a file, its requirement wins in the same way, and Claude is to state that plainly, once.

The offer letter is an application of the plugin's override rule and not an exception to it. Under that rule, a stated preference for HTML removes only files that existed purely as a courtesy format, and never a file the mechanism requires.